**Does git still pull missing objects on demand when Claude Code sets up a worktree? I work from a partial clone.**

It depends on your setup. Claude Code 2.1.309 (October 22, 2026) changed worktree creation and worktree reuse so that git no longer fetches objects on demand in two cases. One is an ordinary clone. The other is a partial clone with a Bash sandbox configured, and such a clone fetches the objects first. If your partial clone has a Bash sandbox configured, expect the fetch to happen up front when Claude Code creates or reuses a worktree.